Tomás manages a locksmith business and wants two things from Claude: a fresh check of how his shop appears in local search, and a way to look back at checks that were already done. He needs to know which tools are involved.

The Local Falcon plugin, listed in the Claude marketplace as an "AI visibility and local search intelligence platform", includes scan tools that fit this request. Their names are:

```
runLocalFalconScan
listLocalFalconScanReports
getLocalFalconReport
```

The names line up with his two needs. `runLocalFalconScan` is the one named for running a scan, while `listLocalFalconScanReports` and `getLocalFalconReport` are named for listing scan reports and getting a report. One detail is easy to mistype: the list tool has "Scan" in its name, but `getLocalFalconReport` does not.